**Q: Which MCP servers do I need for the anthropics/healthcare prior-auth intake?**

Three MCP connectors are required by the Intake & Assessment subskill of the Prior Authorization Review Skill, and each handles one kind of healthcare data validation:

1. The NPI MCP Connector performs provider verification.
2. The ICD-10 MCP Connector validates diagnosis codes.
3. The CMS Coverage MCP Connector searches for and retrieves coverage policies.

CPT/HCPCS procedure codes are outside this required set. For those, the skill accepts a custom MCP connector if one is available and otherwise uses WebFetch on official CMS websites.